`org_claude_code_managed_settings_assignment_deactivated` is a Claude Compliance API activity type returned by `GET /v1/compliance/activities` as an `OrgClaudeCodeManagedSettingsAssignmentDeactivated` object. It records that a group with an assigned Claude Code managed-settings profile was deleted, with the result that the profile no longer applies through that group. The deleted item in this event is the group; deleting a profile is recorded separately as `org_claude_code_managed_settings_profile_deleted`.